**Batch API requests are single-shot**

The Batch API on the Claude API processes requests asynchronously, and each request in a batch is single-shot: there is no tool loop in the middle of a batch. This limits where it belongs in an agent workflow. The tool-using agent loop itself does not fit, while a step that needs only one response does. An initial triage or classification pass is a natural example, such as a quick read of every insurance claim to decide which ones need the agent at all.